**Q: Two engineers here disagree. One says prompt length drives Claude API latency, the other says it only affects the bill. Who's right?**

Each is describing a different wait. Every uncached input token adds to TTFT (time to first token), and it does so on every call that sends that token. If what you care about is how soon the first token arrives, your first engineer is right and trimming the prompt is a real latency lever. If you care about how long the whole task takes, most of the time usually goes to writing output, and a shorter prompt mostly saves cost, which is your second engineer's point. Decide which wait matters for your product before investing in prompt trimming, then check the change on an eval.